**Internal ticket (illustrative): expired certificate on the second Docker Compose host**

**Request.** Our Claude Enterprise MCP tunnel runs on two Docker Compose hosts. The setup component issues the server certificate, and host B, which we added later, copies it from host A, the first host. Host B's certificate has expired. May I run the renewal on B?

**Reply.** Please don't. An added host doesn't renew. If A's certificate is also due, renew it on A, and then copy the new certificate to B. Had we issued the certificate ourselves, we would renew it through our own process and skip the setup component's steps.

Check two things on A beforehand:

- If everything in `data/` was lost, create the data directory again. Docker can signal this with `bind source path does not exist`.
- If the most recent setup run failed, run setup again.

Then run this in A's deployment directory:

```bash
docker compose run --rm -T setup renew-cert --output=dir:/data --renew-before=720h
```

Read the log for one of these results:

- `certificate renewal completed successfully`: A has a new certificate, so copy it to B.
- `not yet due for renewal; skipping`: A's certificate has over 30 days left, so B only needs the copy.
- `setup did not finish the change to a new CA` or `run init first`: run setup, then retry the renewal.

**Before closing.** This certificate has a daily renewal. If it stopped, or if the manual run failed, correct the cause. On Docker Compose, check the renewal schedule. On Helm, the equivalents are the logs of the renewal CronJob's failed Jobs and the egress policy's `cert-renew` rule.

A research preview tunnel needs release 3.0.0 or later for these steps.